# Design note: pushed and requested tool results in an MCP App

An MCP App's UI, written here in TypeScript, talks to its host through an instance of the `App` class from `@modelcontextprotocol/ext-apps`. Tool results reach the UI in two directions, and a design should say which one feeds each element on screen. In the snippets, `app` is the `App` instance, `serverTimeEl` is the element that displays a time, and `getTimeBtn` is a button.

**Pushed by the host.** `app.ontoolresult` is a callback, and the host decides when it fires by delivering a tool result. One such moment is the first call of the tool, when the UI renders, which makes the callback suitable for filling in initial content. The usual handler finds the text item in `result.content` and falls back to a marker if there is none:

```typescript
app.ontoolresult = (result) => {
  const time = result.content?.find((c) => c.type === "text")?.text;
  serverTimeEl.textContent = time ?? "[ERROR]";
};
```

**Requested by the UI.** `app.callServerTool()` reverses the initiative: the app invokes a tool on the MCP server when it chooses, such as after a click.

```typescript
getTimeBtn.addEventListener("click", async () => {
  const result = await app.callServerTool({ name: "get-time", arguments: {} });
  const time = result.content?.find((c) => c.type === "text")?.text;
  serverTimeEl.textContent = time ?? "[ERROR]";
});
```

The cost is a trip to the server and back on each call. The interface should therefore be designed to handle that delay gracefully.

**Other channels.** Some needs are not tool calls. For writing logs, opening a URL, or passing structured data from the app into the model's context, `App` offers further methods.